Seamless playback in the ElevenLabs and Claude voice assistant comes from a custom audio queue, and minimal latency comes from WebSocket-based streaming. Real-time microphone recording is done with sounddevice, while context retention supports a continuous conversation. All four are implemented in `stream_voice_assistant_websocket.py`, the script that the ElevenLabs <> Claude cookbook in Anthropic's claude-cookbooks repository presents as production-ready.